A graphic designer asks Claude to look through a campaign folder in OneDrive. Claude can't open the labeled PowerPoint deck, yet a plain text brief in the same folder isn't stopped. He reports this to IT as a bug.

This matches how label blocking works in Claude Desktop's local Microsoft 365 connector. The administrator's `sensitivityLabels` list names Microsoft Purview sensitivity labels to block, and in SharePoint and OneDrive it applies to Word, Excel, PowerPoint, PDF, and MP4 files, identified by extension. File checks start with Claude Desktop 2.37337.1.

Other file types, such as text files, images, and archives, aren't blocked by the list. That holds whether they're stored in SharePoint or OneDrive or attached to an email that isn't blocked. When an email itself is blocked, its attachments are blocked with it. To limit access to the text brief, IT relies on the organization's own access controls.